**How to relay handoffs and route links in an Android virtual-agent web view, following the Zoom plugin**

This guide draws on `js-bridge-patterns.md`, an Android example in the virtual-agent skill of the Zoom plugin, which lives in Anthropic's `knowledge-work-plugins` repository under `partner-built/zoom-plugin`. That file covers native bridge injection, support handoff relay and URL governance. The steps below apply the second and third of those patterns.

**Step 1: Listen for the handoff event.** The page signals a handoff with a window event named `support_handoff`. Inject a listener for it from Kotlin by loading a `javascript:` string into the web view:

```kotlin
private fun injectHandoffFunction() {
    val js = """
        javascript: window.addEventListener('support_handoff', (e) => {
            AndroidHandoff.handleHandoff(JSON.stringify(e.detail));
        });
    """.trimIndent()
    webView.loadUrl(js)
}
```

**Step 2: Expect a JSON string.** When the event fires, the listener converts `e.detail` to JSON and passes it to `AndroidHandoff.handleHandoff`. What arrives there is the serialized `detail` field of the event.

**Step 3: Decide where links open.** URL governance, in the example's terms, is the policy for whether a link stays in the app or opens in the system browser. The plugin's guidance puts that policy in `shouldOverrideUrlLoading`.

**Step 4: Handle links marked `target="_blank"`.** The guidance lists these separately and says to handle them with multi-window callbacks. An Android app that follows the example thus uses two mechanisms for links: `shouldOverrideUrlLoading` for the in-app versus system-browser decision, and multi-window callbacks for `target="_blank"`.